**Wire bytes as the storage format**

Wire bytes are the exact data exchanged with the Claude API: the `messages` array as it was sent and assistant content as it was received. History for preserved thinking is stored in that form, since models such as Claude Mythos 5.1 check `thinking` blocks against the preceding conversation and only a limited, listed set of differences is tolerated. ORM objects, dataclasses and "normalize" steps are where drift enters, in interior whitespace, number formatting, key coercion and string-versus-block shapes.